During a long planning session with his AI tool, a restaurant owner agrees on a new fish supplier, fixes a wrong delivery day and finishes the spring menu draft. He wonders at which moments any of this gets written into the memory his team shares.

The Dazzer plugin in the Claude plugin marketplace answers this in its capturing-what-settles skill, one of the skills that carry Dazzer's rules for using its memory. The skill says work is captured at each boundary where a decision, fact or correction settles, or a task finishes. In his session the supplier choice is a settled decision, the delivery day is a correction and the menu draft is a finished task, so each one is such a boundary. The skill covers confirming what is already recorded and saving what is new.